**`disable_parallel_tool_use` appears in both Ring 1 requests**

`disable_parallel_tool_use` is a key within the `tool_choice` argument, and Ring 1 of Anthropic's "Build a tool-using agent" tutorial sets it to `True` together with `"type": "auto"`. Ring 1 is the single-tool, single-turn Python program for the Claude API. It passes this value on the initial request and again on the follow-up request that returns the tool result.

```python
response = client.messages.create(
    model="claude-opus-5-6",
    max_tokens=1024,
    tools=tools,
    tool_choice={"type": "auto", "disable_parallel_tool_use": True},
    messages=[{"role": "user", "content": "Schedule a 30-minute sync with alice@example.com and bob@example.com on Monday, March 30, 2026 at 10am."}],
)
```